**A blank chat and no idea where to begin**

Ines has just joined a charity as a grant writer. She has a folder of past applications and isn't sure what to ask Claude for.

Her first Cowork project can make the opening move. If the organization deploys Claude Desktop with its own model provider and has turned on the project coordinator, Claude writes first in the chat of a user's first project, unless the user writes before it does.

What it writes depends on what the project holds. With a goal, files from the computer, or a linked folder, Claude reads the files and then suggests up to four pieces of work or asks what it needs to know. If the project still has only a name a few seconds later, Claude asks what she would like to start with. Ines links her folder and holds off typing.